Kenji maintains an internal agent runner and wants his own code to be called at two moments that he has been guessing at from logs: when a run is interrupted, and around the shell commands that skills use.

Hooks are the way to attach code to named events in the Claude Agent SDK for TypeScript, and two releases added events for these cases. Version 0.3.332 added the `PreSkillShellCommand` hook event together with its input and output types. Version 0.3.335 added the `Interrupt` hook event and the `InterruptHookInput` type.

To use both, Kenji needs 0.3.335 or later; for `PreSkillShellCommand` alone, 0.3.332 is enough. When he registers them, the value for each hook event and each matcher's `hooks` must be arrays, a requirement that version 0.3.327 introduced.